Because an enabled Claude Code plugin takes up context in every session, its footprint is worth checking at two stages. To find installed plugins that are candidates for turning off, run `/plugin` and read the **Not used recently** group on the **Installed** tab. To preview the footprint ahead of installation, select the plugin under **Marketplaces** in that same command, where those from Anthropic's official marketplace display an estimate labeled **Context cost**.